When Priya listed her knitted baby blankets on Etsy, she picked the first section of the site that seemed close enough and skipped the fields for colour and size. Months later she wonders whether the blankets are filed in the wrong place.

The category-and-attributes skill in the SEO Optimize Listing for Etsy plugin, available in the Claude marketplace, is built for this question. It checks whether an Etsy listing is in the right category, and it fills in the listing's attributes, which are item details such as colour, occasion or size. The skill is meant for when a seller asks about categories, attributes or item details.

With the plugin added to Claude, Priya could ask, "Is my baby blanket in the right category, and which item details are missing?" According to the plugin's marketplace listing, she approves every change.